Token counting calls can break along with Messages API calls when code moves from Claude Fable 5 to Claude Fable 5.2. Both return a 400 `invalid_request_error` for `claude-fable-5-2` if the request forces a tool call, whether it demands any tool or names a particular one. Claude Fable 5 allowed both forms. The parameter at fault is `tool_choice`: look for `{type: "any"}` and `{type: "tool", name: "..."}`. Its other two types, `auto` and `none`, are accepted by both models.